**Q: If Opus only receives extracts of four quarterly PDFs, does it do real cross-document analysis or just restate each one?**

It analyzed across documents in the sample run of "Using Haiku as a sub-agent" (Claude Cookbook, published March 13, 2024). Working from what the Claude Haiku 5.5 sub-agents extracted from Apple's four fiscal 2023 quarterly statements, Claude Opus 5.5 built a table of net sales with quarter-over-quarter and year-over-year changes. Sales went from $117,154M in Q1 to $94,836M in Q2 (down 19.1%), then to $81,797M in Q3 (down 13.7%), and back up to $89,498M in Q4 (up 9.4%). Year-over-year declines narrowed from 5.5% to 2.5%, 1.4% and 0.7%. Opus 5.5 also pointed out that the four quarters add up exactly to the reported full-year total of $383,285M.